A user who has been shown several merch designs in the chat can keep the ones they like, adjust them with plain-word instructions, and store the results in a collection. Picking, refining and saving in this way is part of the workflow of Merch Maker, the custom merch design plugin on the Claude marketplace whose tagline is "Turn an idea into merch."